**Q: I figured the AI governance starter list in the regulatory-legal plugin would be all European bodies. Is that so?**

No, it mixes US, European, international and secondary sources. The reg-feed-watcher source catalog in Anthropic's claude-for-legal repository suggests that an AI governance team start with the Federal Register filtered to FTC, HHS, NIST and Commerce, along with NIST Cybersecurity RSS. The EU entries are the EU Commission Press Corner and EDPB, and the international ones are the OECD AI Observatory and the Council of Europe. California contributes the California AG (ADMT) and the California Privacy Protection Agency (CPPA). Three secondary sources, meaning commentators rather than regulators, complete the pack: IAPP, the Future of Privacy Forum (FPF) and Artificial Lawyer.